**Q: I keep finding Zoom Meeting SDK web samples that look nothing alike. Some call `ZoomMtg` and others call `ZoomMtgEmbedded`. What's going on?**

You're seeing two different web integrations. The Zoom plugin's Meeting SDK forum-questions reference, in Anthropic's knowledge-work-plugins repository, flags the confusion between them as a recurring topic. Client View is loaded from the CDN and uses the `ZoomMtg.*` callback style. Component View is installed through npm, offers promise-based APIs, and uses this call:

```js
ZoomMtgEmbedded.createClient()
```

A sample built on `ZoomMtg.*` callbacks is therefore Client View code, and one that uses `ZoomMtgEmbedded` with promises is Component View code. Identifying which view a developer uses is among the first routing questions the reference recommends.